**Reading a session one model request at a time**

Following a session request by request became possible in the Claude Console on August 19, 2026, when the transcript started grouping its content by model request. A timeline minimap was added as well. Questions about mounted resources, activity per thread, statistics per tool, raw events, or the session's details and cost were answered in an Inspector panel. Together these formed the redesigned session viewer.